A birdwatching app pairs its sightings function with web search, a server tool that the Claude API runs. When Claude calls both together, the search waits for the function's result, and two of the app's follow-up requests fail with a 400 `invalid_request_error`. The wording identifies each mistake.

- ``but no `web_search` tool was provided``: the follow-up's `tools` array no longer defines the waiting tool. Resend the same array, including `{"type": "web_search_20250305", "name": "web_search"}`.
- ``was found without a corresponding `web_search_tool_result` block``: text or other content came after the `tool_result` blocks, which ended Claude's turn before the search ran. Send a user message containing only `tool_result` blocks.

These strings are specific to web search. For other server tools the names in the messages differ, so alert rules should not depend on `web_search` alone.